**Troubleshooting: a removed person still seems to have a connector session**

*Applies to:* Enterprise-managed auth for Claude connectors (Team and Enterprise plans), where an admin authorizes connectors centrally for the organization.

*Symptom:* You removed someone, but a session they already had with the connected service has not ended.

*Cause:* Existing sessions end when the connector's access token expires or is revoked. Token lifetimes and lifecycle are managed by the connected authorization server and, if you use IdP-managed auth, by your identity provider (IdP). Removing the person does not by itself end a session that is already open.

*What to check:* Start with the connector's identity source, because revocation differs between the two.

**IdP-managed auth (generally available).** Deprovisioning the person in your identity provider removes their connector access at the same time. A session that was open beforehand still lasts until its access token expires or is revoked. For questions about how long that takes, look to the identity provider and the connected authorization server, since they manage the token.

**Claude-issued auth (beta).** Removing the person from your Claude organization stops Claude from signing them in to the connector. That is only part of the job: remove them from the connected service as well. Here too, an existing session continues until token expiry or revocation, and the connected authorization server manages the token's lifetime.

*Summary by identity source:*

| Identity source | Removal action | Token managed by |
|---|---|---|
| IdP-managed | Deprovision in the identity provider | Connected authorization server and identity provider |
| Claude-issued | Remove from the Claude organization and from the connected service | Connected authorization server |